**`read_network` (browser toolset, beta Messages API)**

`read_network` is a tool in the browser toolset of the Claude Platform's beta Messages API, and its input type is `BetaBrowserReadNetworkInput`. It returns the network requests recorded since the driver attached to the tab and since the last read. Each request takes one line and gives its method, URL, status, MIME type and timing. For a tab that was already open before the driver attached, an empty result does not mean that the tab had no traffic.

```json
{ "type": "tool_use", "id": "call_1", "name": "read_network", "toolset_name": "browser", "input": {} }
```